**Questions and answers: what travels through `api.anthropic.com` in a Claude Code self-hosted environment**

Self-hosted environments run Claude Code cloud sessions on runners in your own network and are in public beta on Team and Enterprise plans.

**Is `api.anthropic.com` just for model calls?**
No. Without a self-hosted Agent Proxy it is a required host on port 443 over HTTPS. Beyond model inference, it handles the runner control plane, session streaming, feature flags, product analytics, JWKS key fetches, and commit signing. Setting `--use-anthropic-git-proxy` adds Anthropic-managed git, which uses WSS.

**Do our claude.ai connectors need `mcp-proxy.anthropic.com`?**
They don't, and you can leave that host off the list, because self-hosted sessions make no use of it. If connector delivery is enabled for your organization, the connectors reach sessions through `api.anthropic.com`.

**With the git proxy flag set, is `api.github.com` covered too?**
It is a separate destination. Allow `api.github.com` on port 443 whenever the runner image includes the GitHub CLI and you hand sessions a github.com credential, for instance a `GH_TOKEN`. This holds whether or not `--use-anthropic-git-proxy` is set.

**What changes if model requests go to a cloud provider?**
A runner that sends model requests to Amazon Bedrock or Google Cloud's Agent Platform needs port 443 access to that provider's endpoints. They serve model requests, model lookups, and credential renewal, and examples include `bedrock-runtime.us-east-1.amazonaws.com` and `aiplatform.googleapis.com`. These endpoints are required only in that configuration.